A cloud administrator at a regional furniture retailer has been asked to let a GitHub workflow sign in to the company's AWS account. No workflow has ever done so there, and she needs to know what the account is missing.

The workflow runs the Claude Security plugin's GitHub Action, a vulnerability scanner, on Amazon Bedrock. For that, the AWS account needs an IAM OIDC identity provider for GitHub, which the job's IAM role will then trust. If the account already has one, she does not create another. Since hers has none, she creates it with two values:

- Provider URL: `https://token.actions.githubusercontent.com`
- Audience: `sts.amazonaws.com`

Her next step is an IAM role for this job alone that trusts the provider. The workflow itself also needs `id-token: write` in its `permissions`.